`/v1/sessions` is the base path for session endpoints in Claude Managed Agents, a beta that uses the header `anthropic-beta: managed-agents-2026-04-01`. Each session requires a pre-created agent.

```
GET    /v1/sessions                        ListSessions (paginated)
POST   /v1/sessions                        CreateSession
GET    /v1/sessions/{session_id}           GetSession
POST   /v1/sessions/{session_id}           UpdateSession
DELETE /v1/sessions/{session_id}           DeleteSession
POST   /v1/sessions/{session_id}/archive   ArchiveSession
```

Sessions support both delete and archive, whereas agents support archive only.